A wrong answer in an eval can trace back to a gap in the prompt. Claude Academy's demo recorded in August 2026 showed this with an extraction prompt for the fictional consultancy Meridian that gave no instruction for reports naming no risk. Claude Haiku 4.5 got five such cases wrong in the same way, and in case r045 it presented a reassuring note about a permit renewal as the top risk instead of returning `null`. What named this kind of mistake was the `explanation` field returned by the LLM judge, the second model grading the answers.